**Our agent makes several Claude calls per job. Should they share a fallback state?**

*Planner call, worker calls, a summary at the end. Ruby SDK. I assumed a state had to map to exactly one chat.*

One conversation is the common scope, but it isn't the only one. With the client-side refusal fallback middleware (beta), a state can also cover any wider set of requests that should move together. The state remembers which entry in your fallback list took over after a refusal, and every request sharing it starts from that entry.

So decide whether a refusal in one call should move the rest of the job to the fallback model. If it should, create one `Anthropic::BetaFallbackState.new` for the job and pass it on each call with `request_options: {fallback_state: state}`. Otherwise, give each conversation its own.